**Q: How do I tell why a connector share on an artifact was revoked?**

Read `reason` on the `claude_artifact_connector_share_revoked` activity from the Compliance API's `GET /v1/compliance/activities`. A connector is an MCP server. The values are:

- `withdrawn`: someone who could edit the artifact, or the sharing member, withdrew it.
- `replaced`: a newer share of a same-named connector on the artifact took over, from another member or from the same member after connecting the connector again.
- `sharer_lost_edit_access`: the sharer could still view the artifact but not edit it. This is recorded when the artifact is next opened, which can be later than the access change.

`unspecified` is never emitted. New values may be added, and you should treat an unrecognized one as `withdrawn`.